To have Claude Desktop send no plugin `hooks` directory to any host in SSH remote sessions, an administrator makes the change on users' devices. It has a cost in local work, since hooks from plugins and hooks that users wrote will no longer run in Claude tab sessions or local Code sessions. The two keys that do this are `disableAllHooks` and `allowManagedHooksOnly`, set to `true` in each device's Claude Code managed settings. The second key makes an exception for plugins that those same managed settings turn on.